The tool request is the second step in the four-step flow of Claude tool use, the feature that connects Claude to external data sources. After receiving a question and instructions on how to get extra data, Claude analyzes the question and asks the developer's server for the specific external data it needs. Given a weather question, for instance, it asks the server to get current weather information. In an implementation for Claude with Amazon Bedrock, the ToolUse part is the code component that matches this step.